Script can execute in the page Claude is controlling even though the script-execution action was never enabled. The route is a navigation whose address carries code, and an approval callable sees only a normal navigation request. In Anthropic's beta browser toolset for Python and TypeScript, this is a `navigate` call with a `javascript:` URL, which works regardless of the `javascript_exec` setting. Drivers must refuse such URLs; the example configuration does it in its URL policy, which rejects them ahead of the `confirm` step.